Sofia asks Claude Code to tidy up her development environment, and partway through it stops to ask before changing `.zshenv` in her home folder. It looks like an ordinary text file to her, and she wonders why it needs her approval.

The question is a safeguard. Claude Code 2.1.160 (June 2, 2026) added a prompt before writing to shell startup files, namely `.zshenv`, `.zlogin` and `.bash_login`, and before writing to `~/.config/git/`. Writes to those locations could otherwise lead to unintended command execution.

When the prompt appears, Sofia reads the proposed change and decides whether it is something she asked for. She approves an edit that she recognizes and declines one that she does not. The same prompt will appear if the cleanup reaches her `~/.config/git/` directory.